The listing for the Sent connector, which lets Claude send customer messages over SMS, WhatsApp and RCS, carries two warnings about Sender Profiles, the organization profiles that the connector manages. Creating a Sender Profile can claim a phone number and incur registration fees. Deleting a Sender Profile can disconnect WhatsApp and release the profile's numbers.